### Listen, then speak: starting a Managed Agents turn in Python

Starting a turn in a Claude Managed Agents streaming loop with custom tools takes two steps in a fixed order. The connection that delivers events is established first, and the user's prompt is sent second, while that connection is live. The prompt is a `user.message` event, and the connection is the one returned by `client.beta.sessions.events.stream`:

```python
prompt = {"type": "user.message", "content": [{"type": "text", "text": "Run the tests."}]}

with client.beta.sessions.events.stream(session.id) as stream:   # step 1
    client.beta.sessions.events.send(session.id, events=[prompt])  # step 2
    for event in stream:
        ...
```